Luis is linking Claude to his agency's fleet maintenance system. The server offers a tool that looks up a vehicle and another that closes a work order. The shop managers asked only for lookups, and only the desktop app should get the link.

When an administrator adds a custom connector in Claude for Government (a connector lets Claude reach another service), two settings cover these needs. Apply to chooses the products that receive the connector, so Luis picks Claude Desktop only. Tool policy lets him switch off any tool that he does not want, so he turns off the one that closes work orders and then saves the connector.

Leaving a tool switched on does not make it run silently. Members are still asked before Claude uses an allowed tool, so a shop manager sees a request before the vehicle lookup runs.